**`ccr:account_id`**

`ccr:account_id` is the Anthropic account ID of the user who created a Claude Code session in a self-hosted environment, in public beta on Team and Enterprise plans. It is a tagged `user_...` ID, equal to `act.sub` with the `user:` prefix removed. The spawn-runner hook's `CLAUDE_RUNNER_ACCOUNT_ID` carries the same value, and `--lock-to-account` accepts it, so all three compare as equal strings. Sessions created by the organization's service identity omit this claim.